**Worked example: matching a Convex chat app to MCP servers**

Consider a React chat application being analyzed by claude-automation-recommender, the read-only skill in the Claude Code Setup plugin that suggests Claude Code automations. The task is to see which MCP (Model Context Protocol) servers in the skill's reference fit the project.

*What the repository shows.* Its dependencies include `convex` and `@convex-dev/agent`. There is a `convex/` directory, and `convex.json` sits at the repo root. Components call `useQuery` and `useMutation` from `convex/react`. Sign-up is a multi-step form, and the project carries issue references like `ABC-123`.

*First match: Convex MCP.* The dependency, the directory and the root file identify a Convex project, where one platform supplies the reactive database, server functions, auth, storage and scheduling. The `convex/react` calls indicate real-time UI (`useAction` counts as well), and `@convex-dev/agent` indicates AI, chat or agent features. A mobile project would show `convex/react-native`. Running `npx convex mcp start` launches the server. The reference says that Claude can then inspect tables, function specs, env vars and logs of the live deployment and execute queries and mutations against it, through tools such as `tables`, `function-spec`, `data`, `run-once-query`, `logs` and `env list/set/get`.

*Second match: Playwright MCP.* A React app with a multi-step form meets two listed cases, UI component testing and form testing. The others are E2E user-flow validation, visual regression testing and UI debugging. Claude could fill in the form on the running app, take screenshots and verify the behavior.

*Third match: Linear MCP.* References shaped like `ABC-123` suggest a Linear workspace. The server also supports sprint planning, backlog management and auto-creating issues for TODOs.

The plugin recommends the top one or two automations per category, so three matches would be narrowed down.